**Three tools, three different setup instructions**

Priya is building a research assistant with the Claude Agent SDK and wants to give it three abilities. One vendor's readme says to run `npx @modelcontextprotocol/server-filesystem`. A second vendor handed her only a web address. The third ability is a small function she plans to write herself. She isn't sure how each one should be wired in.

All three fit the Model Context Protocol (MCP), the open standard for connecting agents to external tools. What differs is the transport, meaning the way the MCP server communicates with the agent. In the Claude Agent SDK, the server's own documentation settles the choice:

* A command to run means stdio.
* A URL means HTTP or SSE.
* Tools you build in your own code use an SDK MCP server.

Priya therefore configures the filesystem server as stdio, the hosted one as HTTP or SSE, and her function as an SDK MCP server.